Porting a board-game rules assistant from Python to TypeScript, a developer copies over a line that changes the output limit mid-run. Now Claude's reply and its rule lookup vanish from the conversation. This is how the TypeScript SDK's tool runner (beta), the helper that executes tools for models such as `claude-opus-5-6`, treats state changes.

`runner.params` reads the current request parameters, and `setMessagesParams()` replaces them. Calling `setMessagesParams()` or `pushMessages()` inside the loop tells the runner you are managing state yourself. The assistant message and tool result from that iteration are dropped, and the next request goes out with your state. Make such calls only when discarding the turn is intended:

```typescript
for await (const message of runner) {
  if (message.stop_reason === "max_tokens") {
    console.log(runner.params.max_tokens);
    runner.setMessagesParams((params) => ({ ...params, max_tokens: 2048 }));
  }
}
```

Pass `max_iterations` to bound the loop.